Noor is a test engineer at a retail chain. She needs a mock response for the code that removes access groups from the chain's Claude Enterprise organization, and so far she has guessed at an empty body.

A JSON body is what she should mock. When the Claude API's beta Delete RBAC Group endpoint (RBAC is role-based access control) succeeds, it answers with HTTP status 200 and a body like this:

```json
{
  "id": "rbac_group_012rppKaSVsmTo6NqRDXQXNF",
  "rbac_group_id": "rbac_group_012rppKaSVsmTo6NqRDXQXNF",
  "type": "rbac_group_deleted"
}
```

In this example `id` and `rbac_group_id` hold the same group ID, and `type` is `"rbac_group_deleted"`. Noor's success test can assert on the 200 status and that `type` value. The endpoint is for Claude Enterprise organizations only, and it cannot delete groups with source type `"scim"`, those provisioned by an identity provider, while a directory is connected.